The customer-managed encryption keys guide has three parts that Anthropic recommends reading before you attach a customer-managed key (CMEK) to a Claude Platform workspace. "What changes with a key" lists the features a key turns off. "What a key covers" explains what your key encrypts. "What revoking a key means" describes the effect of revoking or disabling it. The reading comes first because a key turns off some features and attaching it is permanent. Deleting your key can't be undone either.